**Reaching iManage, NetDocuments, Ironclad and Bloomberg Law from Claude**

Copying text between systems, switching tabs and explaining the same background again are the chores that Anthropic says its connections to legal tools remove. A team that already works in iManage, NetDocuments, Ironclad or Bloomberg Law can link those tools to Claude. These four are among the systems that Claude for legal teams connects to.